An agent asked a financial question may open a detailed CSV even though a summary figure was already loaded as background context. In the Claude Cookbook's chief of staff tutorial (September 12, 2025), built on the Python Claude Agent SDK with `claude-opus-5-5`, this preference for granular, authoritative data is treated as normal behavior that production systems benefit from. It can happen because the file holding the summary only guides the agent and does not restrict which data it consults. That file is CLAUDE.md.